A travel-booking team is moving its self-hosted Claude Managed Agents server from the Claude API to a cloud provider. One developer has begun a script that rewrites the model name in each of forty agent definitions to the cloud's naming style.

The script is unnecessary. Agents on a self-hosted server name models by their Claude API IDs, such as `claude-opus-5-6`, and the server translates that ID for the provider chosen by `inference.provider`. An itinerary agent that names `claude-opus-5-6` therefore runs unchanged under any provider that serves that model. On Amazon Bedrock, for example, the server by default adds `us.anthropic.` in front of the ID itself.

Two conditions remain. The chosen provider must actually serve the model that the agent names. And when a model is newer than the server's release, the team might need to add it to the server's settings.